**Where the one-time relay token for an MCP tunnel appears**

A C# app that creates an MCP (Model Context Protocol) tunnel gets the one-time relay token from the create response, in a field named `token`. This was a beta change in release 12.52.0 of the Anthropic C# SDK, published on 2026-09-30. Alongside it, `Tunnel` gained an object that callers can read but not set, named `transport`.